**What happens when you configure nothing: defaults of the computer toolset**

A developer who writes a desktop driver for Anthropic's Python or TypeScript SDK inherits several defaults from the computer toolset, which is in beta. Most of them are permissive.

Implementing a tool switches it on. No separate step enables it.

Approval doesn't exist until you add it. The SDK has no prompt of its own and consults no person. It runs each call that your `confirm` callable approves. A mouse-only driver constructed without `confirm` runs every call, so every click lands unreviewed.

Keyboard tools are the one place where the toolset stops you. When a driver implements `type`, `key`, or `hold_key` and receives no `confirm`, its constructor raises a configuration error. You can resolve that by passing the callable or by turning those tools off through `configs`. Passing a callable doesn't guarantee that a human is involved, because that depends on what the callable does.

Sizes are unbounded. The SDK doesn't cap `duration`, `repeat`, or `scroll_amount`. Your driver has to refuse a `wait` lasting minutes, an extreme `repeat` or `scroll_amount`, or a point beyond the screenshot's edges. It does so by raising the `ToolError` exception (throwing it in TypeScript), and it shouldn't adjust the value to fit.

Your own `confirm` has a default too, namely its answer for a tool it doesn't name. If it asks only about listed tools, that answer is approval, and it extends to tools added later. To fail closed, approve just `screenshot`, `zoom`, `cursor_position`, and `wait`, which have no effect on the desktop, and ask about all the others.